**Q: My experience with vendor demos is that the sample data is rigged so the agent wins on the first try. I assume the Claude Managed Agents cookbook data is the same?**

No. Each fixture (sample input) in `managed_agents/example_data/` of Anthropic's claude-cookbooks repository has at least one trap or wrinkle planted in it. The directory's `OVERVIEW.md` gives three examples: a dependency between two bugs, a stale documentation file that disagrees with the code, and a receipt that sits right on the edge of an approval threshold. It states the goal directly: "to give the agent something to actually grapple with rather than a toy that always succeeds on the first try."